A tabletop-game studio generates dialogue for non-player characters with the Claude API. It inherited an old scoring suite for tavern scenes and now needs a fresh one for combat banter. The lead wonders whether reviewing the old suite and writing the new one call for separate quality standards.

One eval health checklist serves both jobs on Claude Platform projects. An eval here means a case set, a runner that executes it and a grader that scores it.

For the new combat eval, every checklist item is a construction requirement. The runner, grader and case set should satisfy each item by default, not after someone flags a problem.

For the inherited tavern eval, the same checklist is a verification pass, run before anything is built on top of it.

In both cases the studio runs the checklist once more before the first full paid pass and before starting a hillclimb.